Tomás leads two junior developers who must ship a literature-review helper inside an existing Python application. Neither has built an agent, and he wants a path from a toy example to importable code.

The Claude Cookbook guide "The one-liner research agent" (September 12, 2025) follows that path with the Claude Agent SDK, building three research agents of rising sophistication:

1. **Stateless research agent.** One-line queries for independent research tasks. Stateless means each `query()` call is its own session.
2. **Stateful agent with memory.** Multi-turn investigations that build on previous findings, using `ClaudeSDKClient` to hold conversation state.
3. **Production module.** Reusable research functions, such as `send_query()` in `research_agent/agent.py`, for integration into applications.

Tomás can assign the stages in order, ending with the module that their application imports. The guide expects comfort with Python async/await, functions and basic data structures.